**Q: If I refuse to share my location with the Claude iOS app, does that break the other phone integrations?**

Declining one permission leaves the other capabilities usable. Claude for iOS requests permissions only when a specific feature needs them, and you can always choose to decline while still using everything else. Suppose you ask for nearby coffee shops, Claude requests your location, and you pick "Don't allow." You can still have Claude draft a text to your team, which needs no permission, or check your schedule if you have granted calendar access. Should you change your mind later, permissions such as Location, Calendar, and Reminders can be adjusted in your device's Settings > Claude.